**`Not loaded: rename .claude/skills/anthropic-skills, then restart`**

This Claude Code startup notice appears when an item was refused for using `anthropic-skills`, the name reserved for skills synced from claude.ai:

```text
Not loaded: rename .claude/skills/anthropic-skills, then restart — its name uses "anthropic-skills", a name reserved for the skills synced from your claude.ai account
```

It tells you what to change for the first refused item only. If several were refused, it ends with a count such as `· 2 more`, and the debug log names each one. Rename the folder, file or workflow it names, or edit the `name:` line it points to, then restart the session.